**Translation lesson: from an `ant` CLI token count to Python**

A shell command and a Python script can ask the Claude API's `count_tokens` endpoint the same question: how many input tokens does this file take on a given Claude model? This lesson starts with the `ant` command-line tool and carries each piece over to the Anthropic Python SDK.

The command counts `CLAUDE.md` for `claude-opus-5-6`:

```sh
ant messages count-tokens --model claude-opus-5-6 \
  --message '{role: user, content: "@./CLAUDE.md"}' \
  --transform input_tokens -r
```

Its Python counterpart is this:

```python
from anthropic import Anthropic

client = Anthropic()
resp = client.messages.count_tokens(
    model="claude-opus-5-6",
    messages=[{"role": "user", "content": open("CLAUDE.md").read()}],
)
print(resp.input_tokens)
```

The pieces line up as follows.

- The subcommand `ant messages count-tokens`, written with a hyphen, becomes the method `client.messages.count_tokens`, written with an underscore.
- The flag `--model claude-opus-5-6` becomes the keyword argument `model="claude-opus-5-6"`. In both, use the ID of the model that will handle inference.
- The `--message` value becomes one entry in the `messages` list, with the role `user`.
- The content `"@./CLAUDE.md"`, an `@` placed before a path, makes the CLI count that file. Python reaches the same result by loading the text with `open("CLAUDE.md").read()`.
- The field named in `--transform input_tokens -r` is the one that Python reads as `resp.input_tokens`.

Files are only one case. Whatever text sits in the user message's `content` is counted, so in Python a plain string can replace the `open(...)` call when you want to size a single sentence or a prompt assembled in memory.